A game studio's tools engineer is porting a Model Context Protocol (MCP) server from an outgoing protocol feature to its recommended successor. One worry keeps him maintaining both code paths: the old feature might be deleted at a moment when the successor is itself being phased out.

MCP's feature lifecycle policy, SEP-2596 (created 2026-04-17), guards against this case. It gives each specification feature one of three states: Active, Deprecated or Removed. The deprecation SEP, which is the proposal that retires a feature, can name a migration target. Before removing the Deprecated feature, the Core Maintainers MUST confirm that this target is still Active.

The check applies only when a target was named, since a deprecation SEP may instead state that no migration path is required. The engineer can find the documented migration path in the feature's row of the deprecated registry.